**Why bother auditing certificates if the stolen setup token for our Claude Enterprise MCP tunnel is already dead?**

Because the revoke stops future changes and leaves past additions in place. While the setup token was valid, its holder could add or revoke a certificate authority (CA) on the tunnel, and any CA they added stays active after the token is revoked. Finding one takes two people. The engineer who runs the tunnel stack lists the CAs that should be there, and an Owner (Owner or Primary Owner) compares that list with **Certificates** on the tunnel's page, reached from **Organization settings > Tunnels** in claude.ai. The Owner checks each token in the same pass.